Three kinds of search match lead to an edit during a move to version 1.x of the `anthropic` Python SDK from 0.x, and one kind does not. Code that calls the SDK gets changed. So does a test, provided it still checks something real afterwards, and so does an in-scope README example, docs snippet or notebook. A match that merely shares a name, like a pydantic `.parse_obj` call, stays as written. Sorting every match into one of these four classes happens first, ahead of any change to a file.